The Python SDK's `client.beta.messages.stream` context manager accepts both an effort level and a task budget, the Claude API beta that gives the model an advisory token allowance for its agentic loop. This request to claude-opus-5-6 sets effort to `"high"` and the budget to 64,000 tokens, collects the final message, and prints its usage:

```python
client = anthropic.Anthropic()

with client.beta.messages.stream(
    model="claude-opus-5-6",
    max_tokens=128000,
    output_config={
        "effort": "high",
        "task_budget": {"type": "tokens", "total": 64000},
    },
    messages=[
        {"role": "user", "content": "Review the codebase and propose a refactor plan."}
    ],
    betas=["task-budgets-2026-03-13"],
) as stream:
    response = stream.get_final_message()

print(response.usage)
```